Developers who want to run Claude as an autonomous agent in a cloud sandbox or a self-hosted sandbox can begin without applying to join a beta program. That open access covers Claude Managed Agents, even though the product carries beta status. It doesn't extend to every feature: MCP tunnels and dreaming belong to a more limited research preview, which does take an access request.